When the first instruction is known before the session exists, a client of a self-hosted Claude Managed Agents server can deliver it in the creation request itself. The agent starts on it immediately. With the Python SDK, the message is a `user.message` event with a text block, passed to `client.beta.sessions.create` through the `initial_events` parameter:

```python
first_message = {
    "type": "user.message",
    "content": [{"type": "text", "text": "List the files in the working directory."}],
}
session = client.beta.sessions.create(
    agent=os.environ["AGENT_ID"],
    environment_id=os.environ["ENVIRONMENT_ID"],
    initial_events=[first_message],
)
```